Only 30,000 specimen photos need labels at a seed bank, so the developer assumed that one bulk submission to Claude would be plenty. Then the assembled requests, images included, came to roughly 400 MB.

A single batch on the Message Batches API has two ceilings: up to 100,000 requests, or 256 MB. The seed bank is far below the first and well above the second, and crossing either one means dividing the job among several batches. Here that is at least two, each kept within 256 MB. A text-only job of 120,000 short requests would meet the count limit instead and also need at least two.

With the Go SDK, the developer tracks both the count and the size while filling each `[]anthropic.MessageBatchNewParamsRequest` slice, calls `client.Messages.Batches.New` once per slice, and stores every `batch.ID` for polling and retrieval.